**Cost note: what refusal fallbacks add to a Claude Fable 5.2 bill**

A team that estimates spending for `claude-fable-5-2` on the Claude API has to decide first whether its requests carry the beta server-side `fallbacks` parameter. Fallbacks are opt-in. A request without the parameter ends when the model declines it on policy grounds, and no second model runs. With the parameter, the API repeats the identical request on the named fallback model within that same call. Claude Fable 5.2 code should include it by default, so an estimate should account for rescues.

A rescued request can produce two charges:

| Part | How it is billed |
|---|---|
| Decline that arrives mid-stream | Normal rates |
| Rescue | The fallback model's own rates, with cache repricing applied automatically |

A decline that comes before any output is a separate case, covered by Anthropic's page "How refusals are billed".

To attribute answers to the right model, Python code should inspect usage. Content is not enough, because sticky turns, which the fallback model serves, carry no `fallback` block announcing a switch:

```python
ran = any(
    entry.type == "fallback_message" for entry in response.usage.iterations or []
)
if ran and response.stop_reason != "refusal":
    print(f"Served by {response.model}")
```

The second condition matters because the fallback model may refuse too, in which case no model delivered an answer.

This estimate does not cover every route. The Batches API rejects `fallbacks`. Amazon Bedrock, Vertex AI and Microsoft Foundry do not offer it, and it is not listed for Claude Platform on AWS; on those platforms the client-side `BetaRefusalFallbackMiddleware` is registered on the client instead.